`evaluation`, the object that names the permission policy behind a Claude Managed Agents tool call's outcome, is missing from events recorded before the field existed. For those older events, infer the policy from the top-level `evaluated_permission`. Read a value of `"allow"` as the `always_allow` policy, and read a value of `"ask"` as the `always_ask` policy.